**Which models won't let me force the advisor call?**

*A helper in our codebase forces `tool_choice` on the first turn so planning always happens. Some models accept it and others reject it. Is there a list?*

For the Claude API advisor tool (beta), these executors (the request's top-level `model`) reject forced `tool_choice`:

- `claude-opus-5-6` and `claude-opus-5-5`
- `claude-sonnet-5-6` and `claude-sonnet-5-5`
- `claude-fable-5-1` and `claude-mythos-5-1`
- `claude-fable-5-2` and `claude-mythos-5-2`

On any of the eight, the request can't compel a consultation with the advisor, the higher-intelligence model named in the tool definition. Skip the forced setting in your helper for these IDs and encourage the call through the prompt. An instruction such as "Consult the advisor before choosing an approach" is the kind of nudge to write, and the executor then makes the call itself.